**INC-2030.md in Anthropic's On-Call Kit**

`test-fixtures/corpus/threads/INC-2030.md` is a file in the GitHub repository anthropics/oncall-kit, Anthropic's On-Call Kit, a reference implementation for putting Claude in a team's incident channel. Its heading marks it "FICTIONAL — test fixture", so the incident it describes is invented. In the thread, dated 2026-05-17, the `deploy-error-rate` alert fires at 16:52, although release r-4412 shipped at 16:10 and 5xx errors began climbing at 16:12. The character Priya Shah rolls the release back, says the alert's window should be 5m rather than 30m, and flags the alert for review.